**Getting scheduled tasks back and running commands from mobile or web**

Scheduled tasks that were still unexpired came back when a Claude Code session was picked up again, beginning with version 2.1.110 (April 15, 2026). Either the `--continue` flag or the `--resume` flag triggered this, and it covered unexpired tasks only. People working from a mobile or web client through Remote Control also gained three commands in that update, namely `/reload-plugins`, `/context`, and `/exit`.